Sofia, who builds a subtitle-translation tool for indie filmmakers, adds extras to Claude Code through a marketplace and would like Anthropic's API reference material to arrive the same way. The `claude-api` Agent Skill, which gives Claude documentation for the Messages API and Claude Managed Agents (beta), can be installed as a Claude Code plugin.

The easiest route is a plain request to Claude Code:

```text
Install the claude-api plugin from the anthropics/skills plugin marketplace
```

If she prefers to do it by hand, she runs two commands in order. The first adds the marketplace, and the second installs the plugin from it:

```text
/plugin marketplace add anthropics/skills
/plugin install claude-api@anthropic-agent-skills
```

The names differ: the marketplace is added as `anthropics/skills`, while the install target ends in `@anthropic-agent-skills`. The plugin is optional, since Claude Code also bundles the skill with no installation.